# Decision Guide: Finding a Tool in the LSEG Connector

The Claude marketplace listing for the LSEG Connector (LSEG is London Stock Exchange Group) says that users can analyze financial instruments, run complex calculations and reach market insights in natural language, because the connector brings institutional-grade market data, analytics and valuation tools into conversational AI workflows. The listing names its tools without describing them, so this guide matches topics to tools by name alone.

**If the topic is currencies,** look at the four foreign exchange tools, which all begin with `fx_`. A spot price, for near-immediate exchange, matches `fx_spot_price`. A forward price, agreed now for a later date, matches `fx_forward_price`. The set is completed by `fx_forward_curve` and `fx_vol_surface`.

**If the topic is a curve,** meaning values laid out across maturities, there are four candidates: `interest_rate_curve`, `credit_curve`, `inflation_curve` and `fx_forward_curve`.

**If the topic is options or swaps,** the listed names are `option_value` and `ir_swap`.

**If the topic is volatility,** choose between two volatility surface tools. A volatility surface shows implied volatility across option strikes and expiries. `fx_vol_surface` is named for currencies, and `equity_vol_surface` is named for equities.

**If the topic is consensus, the economy or a company's fundamentals,** the `qa_` prefix marks the group: `qa_ibes_consensus`, `qa_macroeconomic` and `qa_company_fundamentals`, in that order.

**If the topic is headlines or past prices,** the matching names are `insight_headlines` and `tscc_historical_pricing_summaries`.